Hana builds fact-checking tools for a newsroom. She worries that her coordinating agent might write up conclusions while helpers are still busy, or give up when one helper times out.

The Claude Cookbook orchestrator-pattern notebook addresses both in the system prompt of its orchestrator, a Managed Agents agent (beta `managed-agents-2026-04-01`, default model `claude-fable-5-1`) with a `multiagent` block. The prompt tells it to split the question, delegate through `create_agent`, run independent pieces in parallel and follow up with `send_to_agent`. A rate limit or timeout means re-assigning the sub-question to a fresh worker, and conclusions wait until everyone has reported. The server provides both tools. The orchestrator cannot see its workers' system prompts, so Hana must keep this description consistent with them. She passes it as `system` to `client.beta.agents.create` in Python:

```python
system=(
    "You are coordinating a team of search workers to answer a hard "
    "web-research question. Your workers have web_search and "
    "web_fetch; you do not. Break the question into focused "
    "sub-questions and delegate each to a worker via create_agent. "
    "Run several workers in parallel on independent sub-questions, "
    "and do not draw any conclusion until every worker has "
    "reported. When a worker reports, decide whether its "
    "findings answer the sub-question or whether to send a follow-up "
    "with send_to_agent. If a worker returns an infrastructure error "
    "(rate limit, timeout) instead of findings, re-assign the same "
    "sub-question to a fresh worker. Once every worker has reported "
    "and you have enough evidence, synthesize the workers' findings "
    "into a single final answer to the original question."
)
```